**Employees keep skipping the prompt to switch**

At a construction company, staff who also belong to another Claude organization keep dismissing Claude Desktop's **Switch and restart** prompt with **Not now**. The administrator considers adding a mode key to the managed profile, which currently sets only app-behavior keys.

On devices that use the Enterprise Admin Console, that would backfire. With `deploymentMode` set to `3p` or `1p`, or `disableDeploymentModeChooser` set to `true`, the profile becomes the whole configuration and the device stops using the console.

He should leave the profile as it is and require users to switch. Under **Organization settings > Desktop 3P > Connection**, he turns on **Require this organization in Claude Desktop** under **Desktop sign-in**. This removes **Not now**. The prompt appears the next time Claude Desktop starts or the user signs in, and the user can't dismiss it. Browsers aren't affected.